**I've shipped cross-platform apps before, but not with Zoom's Video SDK. What tends to go wrong that I should plan for up front?**

The Zoom plugin for Claude, in its guide "Native Video SDK Multi-Platform Delivery" from Anthropic's knowledge-work-plugins repository, names four failure modes to plan for in advance. One is a feature mismatch between a wrapper and the native SDK, and the guide singles out Unity as especially affected. Another is event naming drift across SDK versions. A third is token claim changes that break only one platform. The last is permission or regression differences that come with each OS release. The guide covers products shipped on Android, iOS, macOS, and Unity.